A florist finds a one-star review saying a birthday arrangement arrived a day late, and she does not know how to structure an answer.

Anthropic's Small Business plugin gives Claude a four-part pattern for negative reviews in its review-reputation skill, to be followed in order:

1. **Name the specific thing.** The reply mentions the late delivery itself, not "we're sorry for your experience," because the reviewer needs to see they were read.
2. **Say what changed,** if anything genuinely did. If the florist has changed nothing, this part is skipped rather than filled with an invented policy.
3. **Move it offline with a real route.** That means a name and a number, not "please contact us."
4. **Stop.** The reply carries no policy explanation and no context about how busy the season was.

The florist reads the draft before it is posted.